To keep long sessions short, a novel-editing companion deletes the oldest exchanges from its `messages` array before each request. On Claude Fable 5.2 those requests start returning 400 errors, and retries of the same body don't help.

Each `thinking` block on Claude Fable 5.2 is valid only against the `system` prompt, `tools` and messages that preceded it, so editing earlier turns invalidates the block. Claude Mythos 5.2 follows the same rule. The fix is an append-only history, in which new messages are added and old ones stay as they were. On Claude Fable 5.2, freeze `system` and `tools` when the session starts, and trim context on the server with compaction or context editing. Send mid-session changes as `role: "system"` messages, on platforms that support mid-conversation system messages.